A Claude response that opens directly with a tool call and has no thinking is the expected result when the request forced that call, even with adaptive thinking turned on (the mode where Claude determines on its own whether to think). The setting responsible is `tool_choice` in the Messages API request. Developers who rely on forcing a call should also know that certain Claude models reject forced tool use.